# Which Permission Policy Wins: Toolsets and Their Entries

In Claude Managed Agents on Amazon Bedrock (beta), a permission policy decides whether a tool call runs, waits for approval or is denied. A toolset holds policies at two levels. Its `default_config.permission_policy` field (Java, PHP: `defaultConfig.permissionPolicy`; C#, Go: `DefaultConfig.PermissionPolicy`) covers the toolset as a whole. Its `configs` list (C#, Go: `Configs`) holds entries for individual tools. Where the two levels disagree, the entry's policy takes precedence.

Each time you send a toolset, the request's contents settle what happens to every entry:

| What the request contains | What is stored |
| --- | --- |
| An entry without a policy | The entry, saved with the toolset's policy from that same request |
| An entry you read earlier and returned | The entry with its own policy, even when the toolset's policy changed |
| No entry for the tool | The old entry is dropped, and the tool follows the toolset's settings, including whether it is enabled |

Two practical rules follow from the table.

First, human approval takes two settings. Put `{"type": "always_ask"}` on the toolset's default, and put it on every entry that names some other policy. An entry that was stored as `auto` stays `auto` when it is sent back unchanged, whatever the default now says. For an agent that does not exist yet, both settings belong in the request that creates it.

Second, deleting entries is a risky way to clear old policies. An update replaces the agent's `tools` (C#, Go: `Tools`), so it has to carry everything in that field that should survive. If the omitted entry was the one disabling a tool, that tool can become enabled.